**`sampling.standalone`: a capability SEP-2260 did not add**

`sampling.standalone` is an example name for a capability flag that SEP-2260 considered and rejected. In that Model Context Protocol (MCP) proposal, created on 2026-02-16, the flag or a similar one would have served servers wanting to send standalone requests, meaning requests issued outside any client request. The proposal introduces no such opt-in. Under its rule, `roots/list`, `sampling/createMessage` and `elicitation/create` **MUST** be associated with an originating client request. SEP-2260 is preserved at Final status, and the current MCP specification is authoritative for later changes.